# Troubleshooting: features that seem missing in a HIPAA-ready Claude setup

These entries apply to commercial customers working under Anthropic's Business Associate Agreement (BAA).

**Covered Models are unavailable.**
Check for zero data retention (ZDR). The models that Anthropic designates as Covered Models require 30-day data retention, so they aren't available with ZDR enabled. The exception is an express authorization from Anthropic for your organization.

**The HIPAA configuration is applied, yet Claude Code still can't use Covered Models.**
On a HIPAA-ready Claude Enterprise plan, applying the HIPAA configuration to Claude Code (local mode) and Claude Cowork (local mode), meaning sessions that run on a member's own computer, lets members use Covered Models in both products under the BAA. ZDR for Claude Code overrides that: as long as the organization has it, Claude Code can't use Covered Models unless Anthropic has expressly authorized the combination.

**Skills are turned off in Claude Enterprise.**
This is the default for organizations that have enabled HIPAA. An Owner can enable Skills in Organization settings > Plugins & skills, in the "Policy" tab. Enabling them does not bring them under the BAA. Skills are usable but not covered, and the administrators who switch them on are responsible for their workforce using them in compliance with applicable legal obligations.

**The BAA is signed, but the first-party API isn't set up for protected health information (PHI).**
The Primary Owner's signature is only the first half. Afterwards the Primary Owner has to reach out to the organization's Anthropic contact or to the Sales team, who turn on PHI use. Even then, not every API feature is covered; Anthropic's Implementation Guide lists which are eligible and which are not.